A mid-sized business in Latin America that wants to qualify leads, book appointments and close transactions without moving customers out of WhatsApp or Instagram is the kind of client served by Vambe. The small Chilean software startup built a conversational AI platform that automates sales chats in those two messaging apps and links them to the client's existing CRMs (customer relationship management systems), payment processors and booking tools.